**The `compaction` block: `null` content and later blocks**

A `compaction` block from the `compact_20260112` edit on the Claude Messages API has `content` of `null` when no summary was generated. The API ignores such a block and nothing is compacted, so keep the original messages. If a later `compaction` block has a summary and no async tool call was running at it (none had `status: "running"` as its latest result before the block), you can drop all messages before that later block. Doing so also undoes any `tool_addition` or `tool_removal` block among them.